# Briefing: what the teacher guide says, and what it leaves unsaid

**Subject.** The teacher file, `cfu_[topic-slug]_teacher.html`, produced by the `k12-check-for-understanding` skill in Anthropic's anthropics/k12-teacher-skills repository. The skill builds formative math checks whose distractors (the wrong answer choices) come from documented misconceptions.

**Contents.** A teacher opening the file finds a meta block, a focus callout and a progression callout. Every item appears in full, and the file supplies the correct answer, an interpretation guide and a summary of what to look for.

**No provenance.** The skill's output guidance forbids this file, and the student file too, from saying where anything came from. A distractor row carries no `KG` or `Training` badge. There is no Source column, and no badge in the meta block or on a callout. Retrieved data still shapes every row, but the document does not narrate the retrieval.

**Empty lookups.** The file never notes that a lookup returned nothing. The skill's reasoning is that an empty progression result is a fact about the retrieval and says nothing about the mathematics. The guide therefore states whatever prerequisite and next-step routing it has and stays silent on the rest.

**No process talk.** Both files must read as though the check simply exists. The skill treats "Confirmed with teacher", "by teacher request" and "as you asked" as the conversation showing through the artifact, and it treats any trace of Claude's pre-delivery checks the same way. The focus is stated as a fact about the mathematics, as in the skill's example: "Two components: identifying coin values, and adding a mixed set of coins".